A developer at a theater ticketing company is ready to close a ticket titled "send tunnel traffic through the company proxy." The logs look clean, but nobody has yet tried the seat-availability server from Claude Enterprise since the change.

Verifying a forward proxy setup for an MCP tunnel has one more step after the log check: test the tunnel with a tool call. This applies to both Helm and Docker Compose installs.

The log check comes first. The developer searches the tunnel client's log for `relay authenticated`, which shows that Anthropic accepted the connect token. Those lines should list the route names, and no `at capacity` line should appear. On Helm, each gateway pod should also show `2/2` under `READY`. Then comes the final step, a call through the tunnel to one of the seat-availability server's tools.